`curl` can call the experimental Claude Code routine fire endpoint from a shell to start a routine, a saved configuration in Claude Code on the web. The command below expects the routine's identifier in `$ROUTINE_ID` and its per-routine bearer token in `$ROUTINE_TOKEN`, and it passes an alert message as context in the `text` field.

```bash
curl -X POST https://api.anthropic.com/v1/claude_code/routines/$ROUTINE_ID/fire \
  -H "Authorization: Bearer $ROUTINE_TOKEN" \
  -H "anthropic-version: 2026-10-21" \
  -H "Content-Type: application/json" \
  -d '{"text": "Sentry alert SEN-4521 fired in prod. Stack trace attached."}'
```